**Q: I already learned the 4D Framework. Now I see Claude Academy has a Capabilities and Limitations framework too. Does it replace the 4Ds, or do I have to choose one?**

Neither. Claude Academy presents the two frameworks as halves of one system. The 4D Framework covers the human competencies of working with AI. The Capabilities and Limitations framework, taught in the AI Capabilities and Limitations course, covers the machine's side through four properties of AI. The link between them is that the properties explain what the 4D competencies are responding to. What you learned about the 4Ds still applies, and the four properties tell you what in the machine makes those competencies necessary.